**Gaps in sec-default's hold on `agent.report`**

Claude Code's sec-default mod sends an organization's agent report past the user tier, the part of the hook chain that holds a person's plugins, but its README lists two leftover cases. First, a fork of an organization's agent reads as `core`, so its report passes through the chain like any other. Second, `provider` for a forked skill or command is that skill's or command's. A person's own skill or command whose `agent:` names an organization's agent therefore reads as `user` at `agent.report`, and the mod does not continue past the user tier for it.